Core Maintainer meetings are the regular gatherings of the group that steers the Model Context Protocol (MCP) specification and overall project direction. They take place every two weeks and cover proposals and the project in general. Notes on proposals should be made public. The Core Maintainer group also strives to meet in person every 3 to 6 months, which is a goal rather than a fixed schedule.